**Letting Claude find tools on demand: which entry to add**

A developer who wants Claude to discover tools as needed, instead of reading every definition up front, adds one small object to the `tools` array of a Claude API request. Pattern-based searching uses the type `tool_search_tool_regex_20251119` paired with the name `tool_search_tool_regex`. Natural language searching uses `tool_search_tool_bm25_20251119` paired with `tool_search_tool_bm25`. These are the two variants of the tool search tool, supported by Claude 4.5 and later models. Written as dictionaries for the Python SDK:

```python
regex_search = {"type": "tool_search_tool_regex_20251119", "name": "tool_search_tool_regex"}
bm25_search = {"type": "tool_search_tool_bm25_20251119", "name": "tool_search_tool_bm25"}
```